**The activate call claims a different organization has used my Google Cloud Storage bucket. What has to be redone, and what becomes of the old resources?**

You need a new bucket. When the Admin API's activate request, or **Test setup** in the Claude Console, gives this result during customer-owned storage setup for Enterprise Frontier Safeguards (beta), delete the storage destination, meaning Anthropic's record of the bucket. Then repeat the create-and-test steps with a new bucket name, working in a new empty folder.

The resources from your first Terraform apply are not moved or removed by this. Its bucket, key, and roles all stay where they are.